`readOnlyHint`, `destructiveHint`, `idempotentHint` and `openWorldHint` make up the current set of Model Context Protocol (MCP) tool annotations, as listed in the Tool Annotations Interest Group charter dated 2026-04-20. Evaluating these four existing annotations is in the group's scope. The question it assesses is whether the set adequately serves the people who write MCP servers and the people who write MCP clients.